**Q: Python example wanted: one Claude Managed Agents session on `claude-sonnet-5-6` with my agent's system prompt removed.**

Use the `agent_with_overrides` form of `agent`, which changes configuration for a single session in Claude Managed Agents (beta). Give `model` a new object and set `system` to `None`, Python's equivalent of `null`, to clear the prompt:

```python
override_session = client.beta.sessions.create(
    agent={
        "type": "agent_with_overrides",
        "id": agent.id,
        "model": {"id": "claude-sonnet-5-6"},
        "system": None,
    },
    environment_id=environment.id,
)
print(f"Model: {override_session.agent.model.id}")
print(f"System: {override_session.agent.system}")
```

The two printed values come from the resolved snapshot in the response. Because `version` is omitted, the latest agent version is the base, and `tools`, `mcp_servers`, and `skills` are inherited from it.